A team lead, Ingrid, wants her refactoring agent to study the codebase and lay out its approach before touching any file. Her app, written with the TypeScript Agent SDK, should also display when that thinking-first phase starts and ends.

Plan mode is the fitting feature. In plan mode, Claude researches and presents a plan before making changes. Two tools mark its boundaries. `EnterPlanMode` enters the mode and takes an empty input:

```typescript
type EnterPlanModeInput = {};
```

`ExitPlanMode` leaves it. Ingrid's app can switch its status label when it sees either tool name and has no fields to parse for the entry call. The exit tool's input may contain an `allowedPrompts` field, but that field is deprecated and ignored, so her app shouldn't build behavior on it.